While tidying an internal HTTP client, Ngozi finds two Anthropic headers on the call that fetches a plugin record for her Claude Enterprise organization. She would like to remove whatever is unnecessary and wonders whether both can go.

Only one can. The call is Get Plugin in the Claude Plugins API, `GET /v1/organizations/plugins/{plugin_id}`. It accepts the header `anthropic-beta: ce-plugins-2026-09-01` but does not require it. A request that leaves that header out must send `anthropic-version`.

Ngozi drops the beta header and keeps the version header:

```bash
curl https://api.anthropic.com/v1/organizations/plugins/$PLUGIN_ID \
    -H 'anthropic-version: 2026-10-21' \
    -H "Authorization: Bearer $ANTHROPIC_API_KEY"
```

Keeping `anthropic-beta: ce-plugins-2026-09-01` would also have been fine, since the endpoint still accepts it. The Plugins API is limited to Claude Enterprise organizations without HIPAA readiness enabled.